**Q: My agent read a huge file twenty turns ago. Surely that only used up context on the turn it was read?**

It uses context on every turn after that too. On the Claude API, tool results become part of the conversation history and count against the context budget on each subsequent turn. When the content is re-fetchable, such as file contents the agent can re-read or API responses it can re-request, tool-result clearing is one of the safest, lightest-touch ways to get the space back. The feature (`clear_tool_uses_20250919`, beta header `context-management-2025-06-27`) replaces old results with a short placeholder. An agent rarely needs a raw result from deep in the history, and if it does, it calls the tool again.